**The eval predicted a saving on our Claude API workload. What makes the real-world confirmation trustworthy?**

Confirm it after cutover in the usage and cost reports, and only where the traffic is attributable to your workload. A shared key is the caveat to check for here.

The before and after periods must then meet four conditions:

1. Both are read from the same API.
2. Both use the same bucket width, the span of time that each report row groups together.
3. Each period starts and ends on bucket boundaries.
4. `ending_at` falls at or before a `data_refreshed_at` value that you have already seen.

Mixing APIs or bucket widths between the two sides breaks the comparison, as does ending a period past the refresh time you observed.